The Microsoft 365 connector for Claude Desktop in Claude for Government needs more than the Microsoft Entra sign-in host and the Microsoft Graph host when it downloads files. Downloads of OneDrive and SharePoint files also require network access from the member's device to the Microsoft tenant's SharePoint and OneDrive hosts. Office documents, such as Word and PowerPoint files, add one more requirement: `*.svc.ms` must be allowed. Microsoft lists that domain with its SharePoint and OneDrive endpoints for the Commercial and GCC, GCC-High, and DoD clouds.